**Q: Writing up causes of lost thinking. Which details per cause, and in what order?**

Give each cause four details: its `pattern`, its site in the code, whether the edit is deliberate, and how many turns of reasoning it costs. Then rank the list by reasoning lost. A cause here is an edit your harness makes to earlier content, which invalidates later `thinking` blocks on Claude API models with preserved thinking, such as Claude Haiku 5.5. A table with these columns, captioned "ranked by reasoning lost", covers it:

```
Pattern | Site (file:line) | Traffic class | Deliberate? | Conversations affected | First-break turn | Reasoning lost (turns)
```